A subscription cancellation can be set for the end of the billing period and later undone, and the Claude Compliance API logs each step as a separate activity. Scheduling the end-of-period cancellation shows up in `GET /v1/compliance/activities` under the type `subscription_cancellation_scheduled`. Reversing a cancellation that had been scheduled shows up under a different type, `subscription_resumed`.